Her company has rewritten its AI policy and replaced several vendors, so a product counsel wants to start her assistant's setup over. She also worries that a stray command could wipe a finished setup by accident.

The cold-start-interview skill of the ai-governance-legal plugin, in Anthropic's claude-for-legal repository, handles both concerns through the `--redo` flag. With it, the skill re-runs the full interview and overwrites the practice profile, the file at `~/.claude/plugins/config/claude-for-legal/ai-governance-legal/CLAUDE.md`:

```
/ai-governance-legal:cold-start-interview --redo
```

Without `--redo`, a populated profile is treated as already configured, and the skill tells Claude to confirm before overwriting it. The counsel should add the flag when she intends a full replacement, keeping in mind that it overwrites the existing profile.